A trainer is preparing a one-page handout for new sales staff who will manage their GoHighLevel to-dos through Claude. She wants a complete list of what the plugin contains so the handout misses nothing.

The Task Manager for GoHighLevel plugin in the Claude marketplace includes seven skills, each covering one kind of job:

- add-tasks creates tasks from plain words.
- complete-tasks marks tasks done or reopens them.
- find-tasks searches tasks.
- more-gohighlevel-tools reads or changes parts of GoHighLevel other than tasks.
- move-tasks changes dates, owners or text.
- plan-my-day plans the day or week.
- project-boards works with GoHighLevel Project Management.

Besides the skills, the plugin includes the Makebox Ghl connector, which connects to mcp.makebox.ai.